# Decision guide: which Claude Code sandbox setting unblocks your tool

When Claude Code's Bash sandbox stops a tool you need, the right setting depends on the platform and on what the tool is trying to do.

| What is blocked | Platform | Setting | Minimum version |
| :- | :- | :- | :- |
| Chromium's or Electron's own sandbox, nested bubblewrap, `unshare` | Linux, WSL2 | `sandbox.allowNestedUserNamespaces` | v2.1.305 |
| Cloning or creating a Git repository in a new folder | macOS | `sandbox.allowNewRepositories` | v2.1.346 |

**Your tool creates user namespaces.** Choose `sandbox.allowNestedUserNamespaces`, a Boolean that is `false` by default. Setting it to `true` has a cost: sandboxing gets looser, and code that started in a sandboxed command can end up running outside the sandbox.

**Your tool is rootless Podman or Buildah.** Skip the namespace key, because blocked user namespaces are only one of the ways the sandbox stops these two. Use `sandbox.excludedCommands`, which runs matching commands outside the sandbox.

**Your `git clone` on macOS ends with `Operation not permitted`.** A sandboxed clone into a new folder of your working directory can fail this way while `sandbox.allowNewRepositories` has its default value, `false`. Turn it on in user settings (`~/.claude/settings.json`) or managed settings:

```json
{
  "sandbox": {
    "enabled": true,
    "allowNewRepositories": true
  }
}
```

The key weakens the sandbox, and its reach is limited. The new folder can be up to two levels inside the working directory, so `lib` and `vendor/lib` both qualify. A path beginning with a dot remains blocked, so the key does not help with a clone into `.build/lib`.